**Can Claude handle a job that spans a website and a desktop program?**

*Okay, so here's my situation. I have a chore where I look something up on a website and then go work in a desktop app, and the whole thing is done through on-screen interfaces. Is there anything from Anthropic that fits?*

Look at Computer Use, Anthropic's collection of tools that lets Claude interact with a full desktop computer environment. It covers three kinds of activity that match your chore. Claude can access websites and browse the internet, it can interact with desktop applications, and it can perform tasks that require navigating a visual interface. Your website lookup falls under the first, the desktop program under the second, and finding the way through on-screen interfaces under the third.